**`Watch its comments yourself` in Claude Code**

`Watch its comments yourself` is one of the messages telling you that Claude can't see a check or a comment on a GitLab, Bitbucket, or Azure DevOps pull request, when `/ship` starts or during a watch. A watch is the work that Claude keeps doing on the pull request from your Claude Code session. The response is to type `/steward`, the command that starts a watch on an open pull request, again in a terminal, repeating any arguments from the earlier run. On bitbucket.org, a token that lacks a scope is one cause, so paste a new token if you're asked for one.